To make an optional capability an official Model Context Protocol extension, an author submits a SEP to the main MCP repository, follows the standard SEP guidelines, and names the responsible Working Group and Extension Maintainers, which is required. Review and acceptance work as they do for Standards Track SEPs. What differs is the label, which tells readers that no core protocol addition is being proposed. SEP-2133, created 2025-01-21 and since finalized, named this new type the Extensions Track.